A marketer who wants to know which campaigns to scale, which to pause and which to fix can get ad performance and website analytics combined in a single Claude answer. The Claude marketplace plugin that offers this is Hermoso AI's Hermoso Ads Reporting. Two conditions apply: its access is read-only, and the user needs an account with Hermoso, which costs nothing to start.